# Code review: an elicitation schema for an MCP server

A Model Context Protocol (MCP) server targeting specification 2026-07-28 proposes this `requestedSchema` for a form-mode `elicitation/create` request, which asks the user for input through a form in the client:

```json
{
  "type": "object",
  "properties": {
    "profile": {
      "type": "object",
      "properties": { "name": { "type": "string" } }
    },
    "tags": { "type": "array", "items": { "type": "string" } },
    "color": {
      "type": "string",
      "enum": ["#FF0000", "#00FF00"],
      "enumNames": ["Red", "Green"]
    }
  }
}
```

**The outer object is fine.** It has `type: "object"` and `properties`. Both `required` and `$schema` are optional, so their absence is not a defect.

**`profile` must be flattened.** The schema is a restricted subset of JSON Schema that allows top-level properties only. Move `name` up into the outer `properties` map. Every entry there has to be a `StringSchema`, `NumberSchema`, `BooleanSchema` or `EnumSchema`, the four members of `PrimitiveSchemaDefinition`.

**`tags` is not a permitted array.** A multi-select enum is the one kind of array that a form can hold. If the tags come from a fixed list, use `UntitledMultiSelectEnumSchema` or `TitledMultiSelectEnumSchema`, which together make up `MultiSelectEnumSchema`.

**`color` uses the legacy shape.** A string with `enum` and `enumNames` is a `LegacyTitledEnumSchema`. It still belongs to `EnumSchema`, beside `SingleSelectEnumSchema` and `MultiSelectEnumSchema`, but a future version will remove it, and `enumNames` is non-standard under JSON Schema 2020-12. Replace it with `TitledSingleSelectEnumSchema`, which shares the single-select group with `UntitledSingleSelectEnumSchema`:

```json
{
  "type": "string",
  "oneOf": [
    { "const": "#FF0000", "title": "Red" },
    { "const": "#00FF00", "title": "Green" }
  ]
}
```